Each morning, a freelancer building a wedding seating planner on the Claude API opens a terminal, digs out a long secret and pastes it into an `export` command, since that command only covers the current shell session. She assumes there is no alternative.

An API key is only one way to authenticate to Claude Platform. Signing in with the `ant` CLI, App Attest and Workload Identity Federation are options too. For work on her own Mac, CLI sign-in is the recommended one:

```bash
brew install anthropics/tap/ant
ant auth login
```

A browser opens. On the first sign-in she selects a workspace, after selecting an organization if she belongs to several. From then on the Anthropic SDK and the CLI use those credentials automatically. There is one exception: when `ANTHROPIC_API_KEY` is set, the automatic use of her sign-in does not apply.